Absence of `transparency_log_leaf_index` on an `anthropic_access` or `cmek_preserve` event from the Compliance API Activity Feed has exactly two causes. One is enrollment: the organization was not enrolled in Access Transparency, either because it had not yet enrolled or because it was between an un-enrollment and a re-enrollment. The other is timing: the event was recorded before the organization's transparency log (beta) was created. Earlier history falls under this second cause for an organization whose enrollment predates the introduction of the transparency log.